**Q: Which deal metrics does Business Pulse track, and how does it call out deals that are going nowhere?**

Under Pipeline, the business-pulse output template in Anthropic's Small Business plugin reports four figures: weighted pipeline with its week-over-week change, coverage expressed as a multiple of the monthly target, closed-won deals this week (an amount and a count), and new deals created (a count and a total). A list headed "Deals needing attention" then names each flagged deal, its stage and the reason: gone cold, slipped or stalled. If no deal qualifies, the report says "No deals flagged this week."